**Q: How can I tell whether a local session came from Claude Code or Cowork? I was planning a strict enum in my parser.**

Read `product_surface` on the session returned by the Claude Compliance API's `GET /v1/compliance/apps/sessions/local`. It names the product the session ran in. Its values include:

- `cowork`: Cowork in Claude Desktop on the user's machine
- `claude_code`: Claude Code
- `claude_science`: Claude Science
- `claude_in_chrome`: the built-in chat of the Claude in Chrome browser extension

Values starting with `office_agents` cover Claude for Microsoft 365 and the Claude add-ins for Google. A strict enum will eventually fail, because new values appear as coverage expands. Treat unrecognized values as opaque, and accept `null`, which means the surface was not recorded.